**Q: One batch is swamping my clusters after scvi-tools integration. How do I even things out?**

Unbalanced batch sizes or incomplete integration are the causes given in the scvi-tools troubleshooting guide from Anthropic's Bio-Research plugin (anthropics/knowledge-work-plugins). Look at the batch distribution first with `value_counts()`. The guide then recommends subsampling to balance: find the size of the smallest batch, draw that many cells at random from every batch without replacement, and join the pieces with `sc.concat`.

```python
print(adata.obs['batch'].value_counts())

balanced = []
min_size = adata.obs['batch'].value_counts().min()
for batch in adata.obs['batch'].unique():
    batch_data = adata[adata.obs['batch'] == batch]
    balanced.append(batch_data[np.random.choice(len(batch_data), min_size, replace=False)])
adata_balanced = sc.concat(balanced)
```